A response whose body your code streams has to be closed dependably, and the Anthropic Python SDK handles this by demanding a context manager for `.with_streaming_response`. On `AsyncAnthropic`, write `async with`; on the synchronous `Anthropic` client, plain `with` does the job. A header lookup such as `request-id` fits inside the indented block.

```python
from anthropic import AsyncAnthropic

client = AsyncAnthropic()


async def main() -> None:
    async with client.messages.with_streaming_response.create(
        max_tokens=1024,
        messages=[{"role": "user", "content": "Hello, Claude"}],
        model="claude-opus-5-6",
    ) as response:
        print(response.headers.get("request-id"))
```